**Copied my text branch for thinking and it doesn't work**

*In my Claude API stream handler (TypeScript) I duplicated the `"text_delta"` case, renamed it `"thinking_delta"`, and left the body alone. No reasoning gets printed. What did I miss?*

The property name changes along with the delta type. A `thinking_delta` keeps its content in `event.delta.thinking`; `event.delta.text` is for `text_delta`. Both arrive inside `content_block_delta` events:

```typescript
for await (const event of stream) {
  if (event.type === "content_block_delta") {
    switch (event.delta.type) {
      case "thinking_delta":
        process.stdout.write(event.delta.thinking);
        break;
      case "text_delta":
        process.stdout.write(event.delta.text);
        break;
    }
  }
}
```

Here `stream` is the value returned by `client.messages.stream(...)`. If the output is still blank, look at the request. On Fable 5/5.1/5.2, Mythos 5/5.1/5.2, Opus 4.7 and later, and Sonnet 5 and later, thinking text is empty unless you send `thinking: { type: "adaptive", display: "summarized" }`.